**Self-verification compared with verification in the math-olympiad plugin**

Anthropic's math-olympiad plugin for Claude Code, a solver for competition math problems, was built around the claim in its README that self-verification gets fooled. Its approach can be set against that failure on three points.

**What the verifier reads.** In the setup that the README criticizes, the verifier sees the reasoning behind a solution and is biased toward agreeing with it. The plugin instead uses what it calls context-isolated verification: the verifier receives the clean proof alone, and the reasoning trace (the working that produced the proof) is never shown to it.

**What the verifier asks.** The general question "is this correct?" is the one that math-olympiad avoids. It uses pattern-armed adversarial checks, which are targeted challenges. One example is "does this accidentally prove RH?", where RH is the Riemann hypothesis. Another is the instruction "extract the general lemma, find a 2×2 counterexample".

**What is said when confidence is missing.** A bluff presents a solution without grounds for confidence in it. The plugin is designed for calibrated abstention, which means that it says "no confident solution" rather than bluff.

The first two differences concern how a proof is examined, one restricting the verifier's input and the other sharpening its questions. The third concerns what the user is told.